Making a list of the apps linked to your personal Claude account is worth doing before you move it into a Team or Enterprise workspace, because you'll be setting each link up again from the organization side. The migration switches off app and service connections rather than carrying them over. For custom connectors you added on your own, expect to re-add them manually, and be aware that your organization's policy might prohibit them.